A volunteer contributor is writing conversion code for Anthropic's TypeScript SDK and meets a piece of content that his code has no way to translate. Turning it into a string would let the program keep going, and he wonders whether that is acceptable.

The CLAUDE.md guide in anthropics/anthropic-sdk-typescript says it is not. For content the SDK can't convert, contributors should throw a typed error, meaning an error with its own class, and the guide's example is `UnsupportedMCPValueError`. The reason it gives is that the caller can then catch it. Quietly turning the content into text is ruled out.

Two neighboring rules cover messages he may also need to write. Inside middleware, where the SDK puts cross-cutting behavior, logging goes through `ctx.logger`. A deprecation message starts with `Anthropic:`.